A new marketing hire at ABC Legal, the U.S.-based legal document delivery company, wants to automate a recurring task but has never written a program. The company's starter kit for Claude Managed Agents, described in Anthropic's August 2026 customer story, means that a builder never has to write software. The builder clones the git repository, copies a starter template and tells Claude Code what the agent should do. What comes back is everything the agent needs: config, prompt, credential store and memory. Each agent lives in its own folder with a standard structure, made up of a JSON config file, a system prompt in Markdown, deployment scripts and operational documentation. Merging a change into the main branch deploys the agent automatically.